`parsed_output` is the attribute on a Claude API message in the Ruby SDK that holds Claude's JSON answer as a typed Ruby object. It is filled when the request uses structured outputs, the feature that makes Claude's response follow a schema, with a class extending `Anthropic::BaseModel` as the format. The SDK derives a JSON schema from that class and transforms it.

```ruby
client = Anthropic::Client.new

class Ticket < Anthropic::BaseModel
  required :subject, String
  required :urgent, Anthropic::Boolean
end

message = client.messages.create(
  model: Anthropic::Model::CLAUDE_OPUS_5_6,
  max_tokens: 1024,
  messages: [{ role: "user", content: "Summarize: checkout is down, fix it today." }],
  output_config: { format: Ticket }
)

puts message.parsed_output
```